**Calling List Telemetry Destination Workspaces on the Claude API**

List Telemetry Destination Workspaces is called on the Claude API at `api.anthropic.com`, with the API key sent as a bearer token in the `Authorization` header. The request returns the workspaces on the list of the telemetry destination whose `tdst_...` ID is in `$DESTINATION_ID`.

```bash
curl https://api.anthropic.com/v1/organizations/telemetry_destinations/$DESTINATION_ID/workspaces \
    -H 'anthropic-version: 2026-10-21' \
    -H "Authorization: Bearer $ANTHROPIC_API_KEY"
```

The `anthropic-version` header is optional for this endpoint.